The prerequisites for API calls on Claude Platform on AWS cover the account, the tooling and the permissions. Your AWS account must be active and subscribed to Claude Platform on AWS. The AWS CLI must be installed and configured. Outbound web identity federation, an AWS STS capability, has to be enabled on the account, which is a one-time step. You also need your workspace ID and the IAM permissions: `aws-external-anthropic:CreateInference` on the workspace, `sts:GetWebIdentityToken` and `sts:TagGetWebIdentityToken`. API key users additionally need `aws-external-anthropic:CallWithBearerToken`.